A `StopFailure` hook in Claude Code, which runs when an API error ends a turn, gets three event-specific fields on top of the common input fields that hooks share. `error` names the type of failure and is the value the matcher filters on. `error_details` is optional and adds more information when there is any. `last_assistant_message` is optional as well.

```json
{
  "session_id": "abc123",
  "transcript_path": "/Users/.../.claude/projects/.../00893aaf-19fa-41d2-8238-13269b9b3ca0.jsonl",
  "cwd": "/Users/...",
  "hook_event_name": "StopFailure",
  "error": "rate_limit",
  "error_details": "429 Too Many Requests",
  "last_assistant_message": "API Error: Rate limit reached"
}
```